The owner of a bicycle repair shop wants an automated assistant to answer the phone while his hands are covered in grease. He needs to build it, handle its phone number and reference material, and try it out.

Each of those jobs can be done from Claude with the Synthflow plugin, which connects Claude to the Synthflow AI voice-agent platform through Synthflow's hosted MCP server. According to the plugin's listing in the Claude marketplace, a user can create and configure voice assistants; manage phone numbers, calls, knowledge bases and actions; and run agent simulations. The work is requested in plain language. The shop owner could ask Claude to create the assistant, then to take care of its phone number and knowledge base, and finally to run a simulation of the agent.